**Fast answers now, slow answers later**

Hiro's Model Context Protocol (MCP) server converts documents. One-page files finish instantly while thousand-page archives take minutes, so he planned an `async` argument that callers would set themselves.

With the MCP Tasks extension from SEP-2663 (created 2026-04-27), that argument is unnecessary. Once the extension is negotiated, the server MAY return a `CreateTaskResult`, a handle the client polls, in place of a standard result such as `CallToolResult`. It makes that choice at its own discretion for each supported request. Hiro can answer small files directly and create tasks for archives.

The server is the sole decider. Clients do not state a task preference on the request, and a client that declares `io.modelcontextprotocol/tasks` is not demanding a `CreateTaskResult`. The current MCP specification governs, as SEP-2663 is a Final historical record.